A modeler has five-year sales forecasts in a spreadsheet, but his write-up says only that growth "should be strong". Task 5 of the initiating-coverage skill, in the equity-research plugin of Anthropic's anthropics/financial-services repository, requires far more. Its Projection Assumptions section is marked critical and must be extremely detailed. It has three parts: revenue by product (1,000-1,500 words), geographic revenue (500-800 words) and other key assumptions (500-700 words). For each major product category, the template states a CAGR (compound annual growth rate), gives 8-12 detailed points with quantified drivers, lists growth assumptions by year and names key risks. For each major region, it states a CAGR and 6-8 detailed points, opening with this line:

```
We project [Region] revenue to grow XX% CAGR from 2024-2029E, reaching $XXM, driven by:
```

He repeats the matching template for every product and region.